**Q: Why isn't `response.content` a string? I just want to print what Claude wrote.**

In the Anthropic Python SDK, `response.content` is a collection of blocks, and each block has a `type`. Text blocks have the type `"text"`, but other types such as `"thinking"` can be there too, so select by type:

```python
reply = next((b.text for b in response.content if b.type == "text"), "")
print(reply)
```

The generator walks through the blocks and keeps only those where `b.type == "text"`. `next()` then returns the `text` of the first match. Its second argument, `""`, is the fallback: when the response has no text block at all, `reply` is an empty string. Keep in mind that this expression gives you the first text block only.